Court-reporting students practise with an app that sends whole mock-trial transcripts to the Claude API for summaries. The developer wrote a handler that offers to shorten the transcript when status 413 arrives. For the longest transcripts the offer never shows, and the log says `prompt is too long`.

That message means the input exceeded the model's context window, the amount of input the model can take in a request. The Claude API reports it as a 400 `invalid_request_error`. A 413 Request Too Large (`request_too_large`) is a different error, caused by a request body above the maximum size or by image data that is too large.

The handler needs a second branch: on status 400, look for `prompt is too long` in the error's `message`. The status alone is not enough, since malformed JSON and missing parameters also return 400.